# The MCP Infrastructure Working Group: Mission and Limits

The Model Context Protocol (MCP) project has a Working Group, the Infrastructure Working Group (Infrastructure WG), that builds and maintains the project's shared infrastructure and automation. Its purpose is to turn routine administration into something that maintainers and contributors can do for themselves, through self-service.

## Governance decides, Infrastructure implements

The group's charter divides the work in two. MCP governance defines who can do what. The Infrastructure WG puts those decisions into effect through standard tools and workflows. Several kinds of decision therefore fall outside its scope: setting governance policy, deciding who holds a role, changing approval requirements, and setting voting rules, moderation policy or communications policy. The group may automate an approval step, for example, but it does not change which approvals are required.

## Where the work begins

The charter directs the Infrastructure WG to start with gaps and with manual work that gets repeated. Infrastructure that already works well should stay where it is. When a change would affect an existing setup, the ownership of that setup, or another team's infrastructure, it needs agreement with the responsible owners. Taking over a service or requiring a migration without the owners' agreement is out of scope.

## Initial leadership

Three people are the initial Leads of the Infrastructure WG. Two come from Anthropic: David Soria Parra, also known as DSP, who uses the GitHub accounts @dsp and @dsp-ant, and Den Delimarsky, who is @localden on GitHub. The third, Sambhav Kothari, is from Bloomberg and uses the GitHub account @sambhav.